A road-trip planner in Go caps its exchanges with Claude at a guessed three rounds, a number that nobody on the team can justify.

The tool-calling pattern of the Anthropic Go SDK needs no such guess. An unbounded `for` loop sends the messages, and the application itself runs each requested tool by switching on `block.Name`. The next pass calls `client.Messages.New` with the grown history and the same `Tools`. A response without any tool use block yields no results, which ends the loop.

```go
for {
	message, err := client.Messages.New(context.TODO(), anthropic.MessageNewParams{
		Model:     anthropic.ModelClaudeOpus5_6,
		MaxTokens: 1024,
		Messages:  messages,
		Tools:     tools,
	})
	if err != nil {
		panic(err)
	}
	messages = append(messages, message.ToParam())
	toolResults := []anthropic.ContentBlockParamUnion{}

	for _, block := range message.Content {
		switch block.AsAny().(type) {
		case anthropic.ToolUseBlock:
			switch block.Name {
			case "get_coordinates":
				// run the function, append to toolResults
			}
		}
	}
	if len(toolResults) == 0 {
		break
	}
	messages = append(messages, anthropic.NewUserMessage(toolResults...))
}
```